# Test plan: a client that renders thinking titles

This plan covers an app that streams Claude Messages API responses with `thinking.display` set to `"titles"`. Thinking titles are a beta feature that sends brief status lines while Claude reasons. The first two cases exercise the request, and the others replay recorded streams against the interface.

| Case | Input | Expected result |
| --- | --- | --- |
| Header left off | `"titles"` without `thinking-display-titles-2026-12-01` | The API returns a 400 error. |
| Streaming turned off | Beta header sent, request not streamed | The API handles `"titles"` as `"omitted"`, and no titles come back. |
| Several titles | Two `thinking_delta` events with text | The second title replaces the first on screen. |
| Blank event | A `thinking_delta` with `"thinking":""` | The event is skipped and the current title stays. |
| No titles | A thinking block that has none | The app's own indicator remains visible. |
| Long pause | Titles end while reasoning continues | The app does not report a stall. |
| Unfamiliar text | Titles reworded or in another language | The text is displayed and no logic changes. |

Fixtures should match the wire format, in which every title is a separate `content_block_delta` event whose `delta` has type `thinking_delta` and whose string ends in `\n`.

The long-pause case reflects the fact that titles can stop before the reasoning does. An app that wants visible movement during that stretch adds an estimated token count to the same stream.

Assertions must not depend on what a title says or on how many arrive. Wording, number and language are all subject to change, which is also why production code should never parse titles.